A request that works from a laptop terminal fails when a ski resort's developer rebuilds it in a low-code workflow tool. The tool is meant to read how Claude is set up in the lift operators' Slack channels, and it reports that the endpoint was not found.

The terminal version used the `ant` CLI, whose commands for the Claude Tag API sit under `ant beta:organization:claude-tag`. The CLI, like the SDKs, sends `anthropic-version` and `anthropic-beta` by itself. The workflow tool sends only what was typed into it, and without the beta header every Claude Tag API request returns `404`, as if the endpoint didn't exist.

Adding both headers to each request in the tool reproduces what the CLI did:

```
anthropic-version: 2026-10-21
anthropic-beta: experimental-claude-tag-2026-10-21
```

The Claude Tag API manages Claude Tag in Slack. It is a beta for Claude Enterprise organizations only.